**One account setting before offering Claude Opus 5.6 to non-EFS customers**

*Product wants Claude Opus 5.6 and a Claude Fable model in our catalog for everyone, including clients who never enrolled in Enterprise Frontier Safeguards. We run on Amazon Bedrock. Anything I need to configure first?*

Yes, the retention mode of your AWS account. A platform that serves Claude Fable models or Claude Opus 5.6 to end customers without Enterprise Frontier Safeguards (EFS) must first set that mode in every Region it uses. For `us-east-1`, the AWS CLI command is:

```bash
aws bedrock put-account-data-retention --mode aws_review --region us-east-1
```

Run it again with a different `--region` for each additional Region. Those clients should also know that Amazon stores and reviews their requests if the requests are retained.